Creating, fetching and listing Skills through the beta service of the Anthropic Go SDK once produced three separate types: `BetaSkillNewResponse`, `BetaSkillGetResponse` and `BetaSkillListResponse`. Release 1.68.0, dated 2026-08-27, replaced them with a single Skill object returned by `client.Beta.Skills.New()`, `Get()` and `List()`, and named it `BetaSkill`. For skill versions, the `BetaSkillVersion*Response` types gave way to `BetaSkillVersion` and `BetaDeletedSkillVersion`.